Two attempts have gone nowhere for a bike-share operator. The developer wants a lead agent to hand station-usage analysis and repair-log review to two helper agents. First she passed the helper list when opening a session, and then she added the helpers next to the lead agent's tools.

Both placements are common mistakes with multiagent sessions in Claude Managed Agents (beta). The list of helpers, called the roster, does not belong in the arguments to `sessions.create()`, and it does not belong in `tools[]`. It is configured through `multiagent`, a top-level field on the agent that leads, known as the coordinator.

She should update the coordinator's `multiagent` field and then start a session that references that agent. Nothing needs to be added to `tools[]` for handing off work, because the coordinator is given delegation tools automatically and decides when to use them.